Gumloop, an AI agent platform on the Claude Marketplace, says in its listing that anyone at a company can use it to build agents and put them to work automating tasks. Claude is one model option: teams can choose it as the model their agents use. The listing pairs this open access for employees with IT control over which models agents are allowed to use.